A serial number supplied on a second turn and a serial number that doesn't exist were both untested when the support-desk example's second recorded run was scored. The session spotted the two omissions at its post-baseline check-in, and the person proceeded with them left open. The eval in anthropics/single-agent-loop-kit has since gained tasks for these cases, though no real model has run them, the as-tool run's README says. They are numbered t18 and t19.